**Specification: allowlists for a gateway that forwards code execution requests**

An internal gateway routes requests that use Claude's code execution tool, which runs Bash commands and file operations in a sandboxed container. It maintains a model list, a platform list and an update rule.

**Models.** Every model below accepts `code_execution_20250825`, `code_execution_20260120` and `code_execution_20260521`.

| Family | Model IDs |
|---|---|
| Opus | `claude-opus-4-5-20251101`, `claude-opus-4-6`, `claude-opus-4-7`, `claude-opus-4-8`, `claude-opus-5`, `claude-opus-5-5`, `claude-opus-5-6` |
| Sonnet | `claude-sonnet-4-6`, `claude-sonnet-5`, `claude-sonnet-5-5`, `claude-sonnet-5-6` |
| Haiku | `claude-haiku-4-5-20251001`, `claude-haiku-5-5` |
| Fable | `claude-fable-5`, `claude-fable-5-1`, `claude-fable-5-2` |
| Mythos | `claude-mythos-preview`, `claude-mythos-5`, `claude-mythos-5-1`, `claude-mythos-5-2` |

Acceptance differs from behavior in one case: on Claude Haiku 4.5 the two newer versions act like `code_execution_20250825`.

**Platforms.** Permitted destinations, each offering the tool as a stable feature, are Microsoft Foundry (hosted on Anthropic), Claude Models on Google Cloud (Anthropic managed), Claude Platform on AWS and the Claude API. For `claude-mythos-preview`, the gateway forwards only to the Claude API or Microsoft Foundry, the two platforms where Claude Mythos Preview supports code execution.

**Adding a model.** An older tool version isn't guaranteed to remain compatible with a newer model. Before a new ID joins the table, the owner rechecks which tool versions and which API support apply, then has callers send the newest version their integration can handle.

**Older type.** Requests carrying the Python-only `code_execution_20250522` are flagged, and their owners are pointed to the documented path for upgrading to the latest tool version.